**Keeping delegation one level deep**

Rafael teaches a programming course and demonstrates Claude Code in class. When Claude delegates a task, the helper sometimes delegates again, and students lose track of who is doing what. He wants helpers that do their own work without passing it on.

Those helpers are subagents, and `CLAUDE_CODE_MAX_SUBAGENT_SPAWN_DEPTH` sets how many layers of them are allowed below the main conversation. At the default of 3, subagents can spawn their own subagents, and one at the third layer can't spawn further. A value of `1` turns nesting off. In Windows CMD:

```batch
set CLAUDE_CODE_MAX_SUBAGENT_SPAWN_DEPTH=1
claude
```

Claude Code accepts a positive whole number in plain digits and ignores anything else, so the limit can be adjusted but not removed. The variable requires Claude Code v2.1.217 or later; in v2.1.217 through v2.1.218 the default was 1.